The complexity limits of structured outputs on Claude Mythos Preview and models numbered 5.5 or lower set three ceilings for each request:

| Limit | Value |
| --- | --- |
| Strict tools (tools with `strict: true`) | 20 |
| Optional parameters (not listed in `required`) | 24 |
| Parameters with union types (`anyOf` or type arrays) | 16 |

Each figure is compared with the combined total of all strict schemas sent in that request, not with one tool or one schema. Additional internal limits also apply alongside these three.